The example flow in the action-creator skill of Anthropic's email-agent demo (anthropics/claude-agent-sdk-demos, local development only) is a made-up exchange about an invoice. The user says, "I need to follow up on the ACME invoice". The agent first searches the emails and finds that Invoice #2024-001 is 15 days overdue. It then creates an action instance, a template filled with specific parameters, which appears as a button labeled "Send payment reminder to ACME Corp for Invoice #2024-001". After the click, the action sends the email and returns "Payment reminder sent to ACME Corp".